**Running tools safely on input the server never checked**

Unvalidated tool arguments can fail at several points, and each point has its own defense. Malformed input that still parses is caught by schema validation ahead of execution. A call cut short is caught by requiring the `tool_use` stop reason. Wholly unparseable JSON raises an SDK exception, which needs a handler. Recovery comes last: a client holding the `tool_use` block sends Claude an error `tool_result`, while one without it sends the request again. All four are mandatory on Claude API streams whose tools set `eager_input_streaming`.